**What to know about a client before a review**

Before performance is examined, a review needs basic facts: who the client and household members are, which accounts they hold (taxable, IRA, Roth, 401(k), trust and so on), and total assets under management (AUM) across them. It also needs the target allocation, risk tolerance and constraints in the Investment Policy Statement (IPS), the client's life stage (accumulation, pre-retirement, retirement, legacy), the date of the last meeting and any action items still open. Claude is told to gather or look these up in Client Context, the first step of the `client-review` skill in the meeting-prep-agent plugin of Anthropic's anthropics/financial-services repository.